**Choosing which model evaluates a stop hook in Claude Code**

Picking a custom model to evaluate a hook became an option for Claude Code users on November 14, 2025. The change applied to prompt-based stop hooks, a hook type that first shipped on October 30, 2025 in version 2.0.30. Version 2.0.41 was the release that added the control, which took the form of a parameter named `model`.